Samuel, a technical writer, maintains a long set of instructions for a weekly check of his team's docs. He has been drafting revisions in his text editor and pasting them into the app's form each time.

He can skip the pasting, because Claude Code Desktop keeps the prompt of a local scheduled task in a file that he can edit directly:

```
~/.claude/scheduled-tasks/<task-name>/SKILL.md
```

If the `CLAUDE_CONFIG_DIR` variable is set, the file is at `scheduled-tasks/<task-name>/SKILL.md` under that directory instead.

Samuel opens the file in his editor, rewrites the prompt, and saves. Changes take effect on the next run of the task. Only the name, description, and prompt are in this file. For the schedule, folder, or enabled state, he uses the task's **Edit** form or asks Claude in a local Desktop session.